**Subpoena Triage and Legal Hold**

Subpoena Triage is an agent in the `litigation-legal` plugin of Anthropic's Claude for Legal repository. It classifies a new subpoena, scopes it and plans compliance with it. Legal Hold, another agent in that plugin, issues, refreshes, releases or reports on legal holds. Subpoena Triage runs with the first command and Legal Hold with the second:

```
/litigation-legal:subpoena-triage
/litigation-legal:legal-hold
```